**Q: Where do I generate the Anthropic API key for Claude on Google Cloud? Since it says "Anthropic managed," I figured I'd need one.**

There is no key to generate. Claude Models on Google Cloud (Anthropic managed) doesn't use API keys, so you don't need an Anthropic API key. Anthropic operates the Claude API, but Google Cloud handles access, and you sign in with your Google credentials.

In practice, your Google account needs the role `roles/claude.user` on the project, and the SDK client gets a Google access token from Application Default Credentials. With your project ID and workspace ID set as environment variables, the Python client is created with no key and resolves your Google credentials itself:

```python
from anthropic import AnthropicGoogleCloud

client = AnthropicGoogleCloud()
```